**Going back one page in the Claude model list**

Stepping backward through paginated results from the Claude API's `GET /v1/models` endpoint takes a cursor marking the start of the current page. The request carries that cursor in the `before_id` query parameter, and the API answers with the previous page. The ID to send is the one that opens the `data` array of models, which the List Models response exposes as `first_id` (a string or null). With that value stored in `$FIRST_ID`, the call is:

```bash
curl "https://api.anthropic.com/v1/models?before_id=$FIRST_ID" \
    -H 'anthropic-version: 2026-10-21' \
    -H "Authorization: Bearer $ANTHROPIC_API_KEY"
```